"Claude for nonprofits in action: AI policy", a tutorial from Claude Academy, shows a policy check that repeats. A development associate asks Claude before connecting any tools, and she asks before sharing her donor list. Each time she asks, Claude checks her organization's own AI use policy and tells her what it says, so the policy is consulted more than once during the task.